**Your own CA: setup reruns on Helm, Argo CD and Docker Compose**

Your own certificate authority (CA) changes how setup is rerun for a Claude Enterprise MCP tunnel.

* **Helm:** when applying a change, meaning neither the first install nor an upgrade failed, place `--set setup.force=true` after `-f values.yaml`.
* **Argo CD:** set `setup.skip: false`, start a full sync, and return `setup.skip` to `true`.
* **Docker Compose:** setup needs no token, so on the first host run only `docker compose run --rm -T setup`.